The backend of a podcast fact-checking tool calls `claude-opus-5-6` from Python with web search. Its developer wants unfinished turns picked up without rewriting the existing branches, and without any risk of spinning forever.

Server-side tools return `stop_reason: "pause_turn"` when the Claude API's server loop reaches its iteration limit. A small resume block handles that case. It goes right after every request, before the other `stop_reason` checks:

```python
for _ in range(5):  # cap the resumes
    if response.stop_reason != "pause_turn":
        break
    messages.append({"role": "assistant", "content": response.content})
    response = client.messages.create(
        model="claude-opus-5-6", max_tokens=16000, messages=messages, tools=tools
    )
if response.stop_reason == "pause_turn":
    raise RuntimeError("giving up: turn still paused after 5 resumes")
```

The limit of five prevents an infinite loop, and the `RuntimeError` reports a turn that is still paused afterward. Once a response has a `container`, each later request also needs `container` set to the last `container.id` received.